"Unity Common Issues", the Zoom plugin's troubleshooting guide for Zoom Video SDK apps built in Unity, closes with an entry headed "Rendering/state mismatch". The entry says to keep scene state synchronized from SDK events. It also says to reset participant objects on leave/rejoin transitions, meaning the points where a session is left and joined again. The Zoom plugin is a Claude plugin for Zoom integrations, stored under `partner-built/zoom-plugin` in Anthropic's `knowledge-work-plugins` GitHub repository.